A project's instructions and memory may show up inside a `text` block of a Compliance API transcript (Claude Enterprise only) from Claude Tag or the new projects experience. Session-level instructions and context of that sort are enclosed in `<session-context nonce="...">`. Guidance about handling a message, or word of what changed in the session, is enclosed in `<system-note>` instead. These XML-style tags wrap only some of the text that Anthropic adds for Claude.